The Jasper plugin for Claude, listed in the Claude Marketplace, provides 12 tools. In the order the listing gives them, they are `generate-content`, `get-jasper-agents`, `get-jasper-audiences`, `get-jasper-brand-voices`, `get-jasper-style-guides`, `run-jasper-agent`, `search-knowledge-base`, `upload-attachment`, `get-jasper-geo-analyses`, `get-jasper-geo-run`, `get-jasper-geo-recommendations` and `get-jasper-geo-trends`. Eight of these names begin with `get-jasper-`, and the remaining four begin with `generate`, `run`, `search` or `upload`.